Code that reads Claude's streamed output as plain server-sent events (SSE) has one platform caveat to account for. Message streaming through the Messages API works on every Claude model, yet one supported endpoint offers streaming without sending it as plain SSE. That endpoint is `bedrock-runtime` on Amazon Bedrock, where streaming is available for all models.